**Some days I don't want the whole business-pulse page. Can I ask for only part of it?**

You can. The business-pulse skill in Anthropic's small-business plugin has four narrower cuts. Saying "just cash" or "financial check" returns only Cash & Finance plus risks related to AR (accounts receivable). "Pipeline only" or "deals check" returns only Pipeline plus stalled-deal risks. With "watch list" or "anything urgent," you get the Watch List and all risks, with no metric sections. The shortest cut is "quick snapshot before a call," which gives the TL;DR and the #1 Priority and no full sections.